**Q: Our jobs hit Claude Sonnet 5.6 with the same prefix about every 20 minutes. Is there a longer-lived cache, and what's the markup?**

Yes. Claude prompt caching has two TTLs (time-to-live, or how long an entry stays cached): 5 minutes, which is the default, and 1 hour, which is meant for cases like yours where 5 minutes is too short. The longer duration costs more to write. On Claude Sonnet 5.6, per million tokens (MTok):

| Token type | Price |
| --- | --- |
| Base input | $2 |
| 5-minute cache write | $2.50 |
| 1-hour cache write | $4 |

A 1-hour write on Sonnet 5.6 is therefore double the base input price and $1.50/MTok above a 5-minute write.